`get_normalized_expression` on a trained totalVI model returns two values, and the second holds denoised protein values, with background noise removed from the CITE-seq protein measurements. Its optional `transform_batch` argument normalizes to a specific batch. The totalVI reference in the scvi-tools skill of Anthropic's Bio-Research plugin stores the output in `adata.obsm["protein_denoised"]`.

```python
_, protein_denoised = model.get_normalized_expression(
    return_mean=True,
    transform_batch="batch1"  # Optional: normalize to specific batch
)

adata.obsm["protein_denoised"] = protein_denoised
```